A command that allocates its own pseudo-terminal inside the macOS sandbox of Anthropic Sandbox Runtime (srt) requires extra rules in the seatbelt profile: `(allow pseudo-tty)`, plus read, write and `ioctl` access to `/dev/ptmx` and `/dev/ttys*`. These rules are added when the boolean `allowPty` is turned on, and its default value is false. Setting it on Linux or Windows changes nothing, because srt reads `allowPty` on macOS only.